**What is Optilogic in the Claude Marketplace?**

Optilogic is a Claude Marketplace listing with the description "AI-driven supply chain design and decision intelligence." Adding it connects Claude to the Optilogic platform. According to the listing, that platform covers two kinds of work. The first is tactical decision-making inside the supply chain that a company already operates. The second is designing the supply chain that the company will need in the future. Optilogic's own wording for this pairing is "the supply chain you have today" and "the supply chain you need for tomorrow," and it presents the platform as one that does both.